**Asking what community skills exist for a legal task**

Questions such as "what else is out there" and "is there a community skill for this", along with any plain request for skill recommendations, have a designated handler in Anthropic's claude-for-legal repository. The handler is also described as running passively inside the workflows of other plugins, though the hooks needed for that are not wired by default. It is the related-skills-surfacer skill in legal-builder-hub, the plugin for discovering and installing community legal skills.